Order matters when a renamed service account is the target of a federation rule: you want the rule updated to the new account before the old one is archived. The Anthropic Terraform provider treats the rename as a replacement, and the change is spread over separate applies for switching deletion protection off, changing the name, and restoring `deletion_protection = true`. The ordering comes from a setting added to the service account beforehand:

```hcl
lifecycle { create_before_destroy = true }
```